**Q: So I've built a `ToolRunner` with Anthropic's C# SDK and want Claude's text written to the terminal chunk by chunk. What does the loop body look like?**

Call `runner.Streaming()`, which returns a nested async sequence with one inner stream per API call. Iterate both levels with `await foreach`, keep the content block delta events, and from those keep the text deltas:

```csharp
await foreach (var stream in runner.Streaming())
{
    await foreach (var streamEvent in stream)
    {
        if (
            streamEvent.TryPickContentBlockDelta(out var deltaEvent)
            && deltaEvent.Delta.TryPickText(out var textDelta)
        )
        {
            Console.Write(textDelta.Text);
        }
    }
    Console.WriteLine();
}
```

Here `runner` comes from `client.Beta.Messages.ToolRunner(...)`, the beta helper that runs tools when Claude calls them. Events that aren't text deltas fail the condition and are skipped, and `Console.WriteLine()` ends the line after each API call.